Seven hundred paragraphs of model-written commentary sit in a spreadsheet, one for each test case of a museum audio-guide writer on the Claude API. The developer needs a short list of what to fix, and prose does not sort.

A per-case eval auditor, meaning one isolated model call that reviews a single test case, should return a structured JSON verdict instead:

```
{"case_id": "...", "flags": {"ambiguous": {"flagged": bool, "reason": "..."}, ...}, "overall": "ok" | "review" | "broken"}
```

`case_id` ties the verdict to its case. `flags` holds one entry per issue type, such as `ambiguous`, each with a boolean and a reason. `overall` takes one of three values: `ok`, `review` or `broken`.

With verdicts in this shape, the developer clusters them by flag type and reports the top issues, naming example case IDs for each.